**Q: MCP has an extensions mechanism. Why didn't the maintainers just turn Roots, Sampling and Logging into optional extensions?**

SEP-2577 (created 2026-04-14) considered that route and chose deprecation. The obstacle is a rule in the Model Context Protocol extensions mechanism, defined in SEP-2133: unless an extension is provided, implementations must behave as if it is not present. Roots, Sampling and Logging are already implemented in many clients and servers as core features. Existing SDKs would have needed that absent-unless-provided logic retrofitted, and they would have needed it across multiple protocol versions. The proposal judged that work complex and error-prone, so it marks the features deprecated and allows their later removal.